**Thinking content that travels back to the API**

Some content in a Claude API response can be used again after it is received, because the application may include it in a subsequent request. Thinking content on Claude Platform works this way. It can reach the application through a stream, and it involves summaries as well as signatures. The unit of the response with these properties is the thinking block.